**Q: Security-minded dev here. What cipher does the MCP Inspector use for its secrets file, and what's the actual threat coverage?**

Given a key, MCP Inspector v2 encrypts the file with AES-256-GCM and stretches the key using scrypt with a random salt generated for each write.

That protects one scenario: the file escaping by itself through a backup, snapshot, copy or commit. The protection assumes that the key is high-entropy and didn't leak along with the file.

It doesn't defend against anyone who can read the key where it is kept, or against code running as the same user. Root on the host and the `docker` group aren't stopped either, because they can read the file, the key, or the process memory that holds decrypted values.